Before her first day at a land surveying firm, a new hire is moved to a team whose permissions come from groups. Her unanswered invitation to the Claude Enterprise (claude.ai) organization carries the standard `user` role, and the developer wants it to say `managed`.

The Admin API changes a pending invite's role or email address by replacement: withdraw the invite, then create another with the right details.

```
DELETE /v1/organizations/invites/{invite_id}
POST /v1/organizations/invites
```

Timing matters, since only an invite whose status is `pending` can be withdrawn. One that already reads `accepted` or `expired` cannot, so the developer checks `GET /v1/organizations/invites/{invite_id}` beforehand. Both write calls need the `write:members` scope, and inviting someone as `managed` also needs `write:rbac_groups`. Creating the new invite sends another invitation email, which is worth mentioning to the recipient.